Estimates & Consensus and News & Analyst Commentary are two appendix groups in the S&P Global plugin's earnings-preview-beta report template that share one citation format. Each entry gives an excerpt, a link to the URL returned by Kensho search, and the query that was used. The template shows one query for each group, the first for consensus estimates and the second for analyst commentary:

```
search("[TICKER] earnings estimates consensus EPS revenue upcoming quarter")
search("[TICKER] analyst ratings price target upgrades downgrades")
```